A site supervisor for a renovation firm spends most of the day walking job sites, talking with subcontractors and taking calls in the van. She records those conversations on her Bota device, but by evening she rarely has the patience to dig back through them. What she wants is a way to bring that audio into the assistant she already uses for planning.

Bota, a plugin listed on the Claude marketplace, does that. It links Claude to the recordings from a Bota device, which cover meetings, calls and conversations held away from a desk. Once she adds it with the Add to Claude button on its listing, she can search her Bota recordings and transcripts, read them and play them back from inside Claude.